At a newsroom, the archive-search helper occasionally crashes mid-query. Sanjay's editing tool then freezes, still waiting for answers, and after a manual relaunch the live updates never resume.

His tool is a Model Context Protocol (MCP) client that runs the helper as a server subprocess over the stdio transport. Specification version 2026-07-28 covers this case: if the server process exits unexpectedly, the client SHOULD restart it. The protocol is stateless, so any requests that were in flight are simply lost. The client can retry them against the fresh process.

The missing live updates have a separate cause. They came from active `subscriptions/listen` streams, and those must be re-established after the restart. Sanjay's recovery routine therefore launches the server again, resends the lost requests it still needs, and issues its `subscriptions/listen` requests anew.